Suppose the attempt to load Anthropic's Cost Optimization page fails, leaving no current measurements for how much each Claude API cost change should save. Filling the gap with a percentage someone recalls would present an unchecked number as fact. The better course is to report the failed fetch and rank the expected savings in relative buckets, without figures. Should the project owner insist on a number when nothing else is available, each occurrence gets marked "unverified - from memory".